**How can I track changes to who is allowed to use one of our organization's plugins?**

In Claude Enterprise, who can use an organization-owned plugin is controlled by installation settings, which the Plugins API sets for the whole organization or for one group. Each time such a setting is set or removed, the Compliance API Activity Feed emits `plugin_installation_preference_updated`.

Plan for one quirk when you process it. The event identifies the plugin by its `name` and `marketplace_id`, not by its `id`. If your records are keyed on plugin IDs, store each plugin's name and marketplace as well, and match on that pair. A change to a marketplace's default setting is recorded separately, as `marketplace_updated`.